`autoModeRules`, the managed-configuration key that adds block and allow rules to Auto mode in Claude Desktop on 3P (third-party mode, since version 6.28899.2), is not a boundary. The reason is that a model applies these rules. That holds for the whole object, including its `hard_deny` list of actions blocked even at the user's request. An administrator who needs to block a tool for certain uses the `disabledBuiltinTools` key.